# Review checklist for a domain file written from the data-context-extractor template

This checklist applies to a reference file built from the Domain Reference File Template, part of the data-context-extractor skill in Anthropic's Data Analyst plugin. A domain file documents one area of data, such as revenue or marketing.

**Structure**
- The file is Markdown, and the template's bracketed placeholders have been replaced with real content.
- Sections follow the template's order: Quick Reference, Key Tables, Key Metrics, Sample Queries, Common Gotchas, and then Related Dashboards where applicable.

**Scope**
- The most-queried tables were documented first. The template's tips say not to try to document everything.
- Column-level detail appears only for important columns, and obvious ones such as `created_at` are left out.

**Table entries**
- Each table under Key Tables shows its location as `project.dataset.table` or `schema.table`.
- A description and a primary key are present.
- Update frequency is given as daily, hourly or real-time, together with its lag.
- A partition column is listed if the table has one.
- Nested/struct fields are noted explicitly, since the tips warn that they trip people up.

**Queries**
- Real query examples are included, following the tip "Real query examples > abstract descriptions".
- Sample queries use real table and column names so that they remain runnable.

**Gotchas**
- Common Gotchas is a numbered list, and every pitfall in it carries an explanation.
- The template leaves room under a pitfall for a "Wrong" approach and the "Right" one.
- The gotchas are prominent, because the tips say they save the most time.